Across three segments of a fitness ad, the presenter's haircut and shirt keep changing, even though the gym owner described them carefully in every prompt. The QuickDesign skill (quickdesign plugin, anthropics/claude-plugins-community) warns against exactly this habit when using Seedance 2.0 Reference-to-Video. Verbose re-descriptions of what a reference already shows dilute the reference anchor, and the result is cross-segment drift in face, hair, wardrobe, setting and smaller props. The skill marks this kind of prompt as wrong:

```
A young man with messy brown hair, a short beard, wearing a black t-shirt,
in a casual indoor home setting with a ceiling fan, warm interior lighting.
He says: "..."
```

The right form points at the reference photo through its label, `@Image1`, the first image passed with `--reference-image`:

```
@Image1 in the same setting. Hands at his sides. He says: "..."
No music score. No subtitles or on-screen text.
```